**Effort raises reasoning but never guarantees a thinking block**

Effort is the Claude API setting to raise when requests came back without a thinking block and needed more reasoning than they got. It has a limit: there is no effort level at which a thinking block is certain to appear. With adaptive thinking, Claude skips thinking on any request that it can answer directly, and this is the most likely explanation for a missing block.